**How to set up member provisioning in Claude Enterprise**

Provisioning is how members arrive in a Claude Enterprise organization, the boundary that contains a company's members, groups, settings, and data. Set it up after deciding how many organizations the company runs.

**Step 1: Configure single sign-on (SSO).** Each organization needs its SSO configuration in place before provisioning turns on. A company with several organizations does this for every one of them.

**Step 2: Choose a provisioning path.** There are two, and both run through the company's identity provider.

| Path | When members are created | Groups |
|---|---|---|
| Just-in-time (JIT) provisioning | The first time the person signs in | Don't sync with JIT alone |
| Directory sync (SCIM) | Pushed from the directory ahead of time | Group memberships are pushed along with members |

**Step 3: Plan for group upkeep.** Under JIT alone, admins create the groups and maintain them by hand. Under SCIM, both the group structure and provisioning are automated, so a team change recorded in the directory carries through to Claude.

**Step 4: Check the directory before relying on sync.** SCIM keeps Claude groups matched to the directory with no manual upkeep, and that benefit assumes the directory is already accurate. The check matters for the rest of the rollout, because any control is only as accurate as the list of members it rests on.